A recruitment coordinator opens a draft protocol with two questions: who will be enrolled, and where will the trial run? If the draft came from the clinical-trial-protocol skill in Anthropic's anthropics/healthcare repository, two rows of the Synopsis (the summary table, Section 1.1) answer her. The Study Population row gives target enrollment in the form N=X, the age range, and health status, meaning healthy volunteers versus patients. It adds a 1-2 sentence summary of key inclusion criteria and a 1-2 sentence summary of key exclusion criteria. The Description of Sites row says whether the study is multi-site or single-site, gives the geographic location (US sites or international, with countries specified), and states the approximate number of sites.